The `vendor-ai-review` skill in Anthropic's claude-for-legal repository sets out what Claude should do when a vendor AI contract does contain flow-down language, that is, wording that binds the vendor's own providers to its commitments. Claude is told to quote the language, verify that it covers the specific term that was flagged, and flag whether it is enforceable. The enforceability question asks who can enforce the clause: the customer, or only the intermediate vendor.